"Do we get to meet the person first?" The head of a two-person data team at a community health organization puts this to his director, since he would supervise any fellow the organization receives and wants to know how one gets paired with them. In Claude Corps Cohort 2, host organizations go through a process of selection and matching, and in that process they meet fellows and are matched with them. So a meeting is part of it. For the details he wants, the on-demand webinar "Claude Corps Cohort 2: How to Become a Host Organization" explains how and when the decisions are made, and how an organization will meet and be matched with fellows. Anthropic, CodePath and Social Finance present it for organizations that applied to host.